`/firetiger:setup` is the onboarding command of the Firetiger plugin for Claude Code. Running it starts a single guided flow with four jobs. It auto-detects the project's stack (Vercel, AWS, GCP, Cloudflare), connects integrations, instruments the code with OpenTelemetry, and creates a monitoring agent. The plugin's usage instructions tell users to run this command to onboard their project.

```
/firetiger:setup
```